**Keeping up with a raw Zoom video stream**

An application that processes slowly can handle only every 2nd or 3rd frame and skip the rest. It can also hold frames in a queue or buffer, shift the work to a separate thread, or request smaller frames by calling `setRawDataResolution(ZoomSDKResolution_360P)`. These four measures apply to raw video capture with the Zoom Windows Meeting SDK, and they appear under "Performance Issues / Dropped Frames" in the Zoom plugin's raw video capture guide.